**When exactly does `OnlyNamedRolesMayRemove` block an assume-role call?**

It blocks the call when the requested source identity is the role's removal identity and the caller isn't one of that role's named removal callers. The statement is in the trust policy of the transcripts and review roles, in the review-only Amazon S3 Terraform copy for Enterprise Frontier Safeguards (EFS) on Claude Platform:

```hcl
{
  Sid       = "OnlyNamedRolesMayRemove"
  Effect    = "Deny"
  Principal = { AWS = "*" }
  Action    = "sts:AssumeRole"
  Condition = {
    ArnNotEquals = {
      "aws:PrincipalArn" = each.value.removal_callers
    }
    StringEquals = {
      "sts:SourceIdentity" = each.value.removal_identity
    }
  }
}
```

As a result, only the named removal callers can assume either role with the removal identity. The customer runs only the file from the **Connect storage** dialog box.